Be as specific as the workload allows when deciding which Kubernetes pods may federate with the Claude API. A projected token's `sub` reads `system:serviceaccount:<namespace>:<service-account>` and its `aud` is the projected audience, so a Workload Identity Federation (WIF) rule can spell out both for `inference-worker` in the `inference` namespace:

```json
"match": {
  "subject_prefix": "system:serviceaccount:inference:inference-worker",
  "audience": "https://api.anthropic.com"
}
```

Widening it is justified only when all of the namespace's service accounts should share one Anthropic service account. The wider value, `system:serviceaccount:inference:*`, ends in the `*` that switches `subject_prefix` to prefix matching.